**Q: Two options on my whiteboard for a desktop-clicking agent: Managed Agents or the Messages API. Which one works with the SDK's computer toolset?**

The Messages API. The browser and computer use SDK toolsets, which are Python and TypeScript SDK classes that connect Claude to a browser or desktop through a driver you supply, are not available on Managed Agents. Wherever the toolsets are offered, the supported API is the Messages API, and its status there is beta. The SDK's tool runner can run the agentic loop for you. In this Python example, `client` is your SDK client and `desktop` is your computer toolset instance:

```python
runner = client.beta.messages.tool_runner(
    model="claude-opus-5-6",
    max_tokens=1024,
    tools=[desktop],
    messages=[{"role": "user", "content": "Type today's agenda into the open text editor."}],
    stream=True,
)
for stream in runner:
    print(stream.get_final_message())
```